Before leaving for the evening, Ravi starts a long background run in Claude Code to repair his authentication tests. In the morning he finds a tidy progress summary and three items still open. On long runs like this, Claude sometimes ends a turn that way.

The `/goal` command addresses this. It sets a condition, and after every turn a separate model checks that condition against the conversation. Claude continues working until the condition is met. Ravi would enter:

```text
/goal all tests in tests/auth pass and lint is clean
```

If Claude wraps up with a summary while tests are still failing, the goal sends it back to the work. Ravi will rarely need `/goal` when he is sitting in the session himself. Its value shows in long background runs that he isn't there to follow.